`Enter` opens the selected footer item in Claude Code, for example a row in the agent panel below the prompt. This holds even when you have rebound `Enter` in the `Chat` context (the main chat input area) to `chat:queueSubmit` or `chat:newline`. `Chat` bindings on keys that the `Footer` context doesn't bind keep working while an item is selected. `Shift+Tab` for `chat:cycleMode` is one such binding.